Anyone with access to a photo in Google Drive can learn where it was taken if Claude uploaded it from Claude Desktop on 3P while the user was signed in to Google's own Drive server instead of a gateway in front of that server. In that case the location and camera details remain in the file. For other sends to managed MCP servers, version 20.10192.0 or later strips those details from AVIF, HEIC, WebP, PNG, and JPEG photos first, though anything the app is unable to read is left in place.